**How to exercise your rights over Anthropic Interviewer data**

Anthropic Interviewer is Anthropic's research survey tool for consumer products such as Claude Free, Pro, and Max. These steps help a participant who wants to access or delete data from a session.

**Step 1: Check the completion date.** Terms differ by date. Sessions finished on or after September 29, 2026 are described in one Anthropic Privacy Center article, and sessions finished at any other time are described in another. The remaining steps are for sessions completed on or after September 29, 2026.

**Step 2: Know what was collected.** Your rights relate to "Study Participation Data". That is Anthropic's term for your interview responses, any associated survey or study metadata, associated account data, and metadata about your participation such as timestamps and session identifiers.

**Step 3: Find out which rights apply to you.** Depending on where you live, you may have rights such as accessing this data or deleting it. Anthropic's Privacy Policy explains the rights and how to exercise them. You can also contact Anthropic.

**Step 4: Recall whether you consented to public release.** The result of a deletion request depends on it:
- Without consent to public release, Anthropic deletes your transcript from its internal stores.
- With consent to public release, Anthropic deletes it from its internal stores and from its public repository as well.

**Step 5: Account for outside copies.** After a public release, Anthropic is unable to guarantee that deletion reaches all copies. Between the release and the removal, other people may have accessed the transcript in the public repository and made their own copies.